**Troubleshooting Claude's Voice Mode**

Voice mode is the spoken conversation feature in the Claude apps. It is on every plan, built first for iOS and Android phones and also available on the web and in the desktop app. Several common problems come down to plan, platform or settings.

**Claude is not using my language.**
Voice mode does not detect your language automatically. Select it in settings before you begin, or prompt Claude to switch. Many languages beyond English work, and they are in beta.

**I want Opus or Sonnet for a voice conversation and cannot use them.**
Check your plan. Running voice conversations on Opus or Sonnet, in addition to the quicker Haiku, requires a paid plan. There, the model you use for text chat carries over as the default, and the model picker lets you change it partway through.

**Claude cannot reach my email or calendar.**
Tool connections in voice mode are a paid-plan feature. On a paid plan, Claude can pull from apps you have connected (email, calendar, docs, Slack) while the conversation continues. Web search is a separate capability that voice mode already had before it could reach connected apps.

**Push-to-talk is missing on my computer.**
That listening mode is offered in the iOS and Android apps. In it, Claude hears you only while the button is held, and releasing the button sends what you said.

**Claude keeps listening when I do not want it to.**
Hands-free mode listens the whole time so that you can speak whenever a thought arrives. Mute the mic at any point in the conversation, or change to push-to-talk on iOS or Android.